Trace a run in which the first model says no. A Python retry loop calls `claude-haiku-5-5`, receives `stop_reason: "refusal"` and moves on to `claude-sonnet-5-5` with the same Claude API request. That model answers, so the loop breaks and `response` holds its reply. Printing the response's `model` and `stop_reason` at this point, with `print(response.model, response.stop_reason)`, produces:

```text
claude-sonnet-5-5 end_turn
```